**Run setup with a new token (MCP tunnels, Claude Enterprise)**

"Run setup with a new token" is the MCP tunnel repair in Claude Enterprise that replaces a setup token that is missing or that setup failed with. It has four steps in a fixed order: get a setup token from an Owner, store the token (on Helm only, since Docker Compose prompts for it), run setup, and revoke the token once setup passes. For a research preview tunnel in claude.ai, the procedure applies only on release 3.0.0 or later.